The **OTLP endpoint URL** is the setting of a Claude API telemetry destination that holds the address of the observability platform receiving OpenTelemetry spans. Changing the host in this URL brings extra work. The header values must be entered again. If the destination also has a **Traces endpoint URL**, that URL must either get the same new host or be cleared.